`kubectl -n mcp-tunnel get secrets` starts the credential deletion for a Helm install of a Claude Enterprise MCP tunnel. Use it to find the `mcp-tunnel` Secret and each one you created for a token, a certificate authority (CA), or a certificate. Edit the delete command to name every Secret you found, then list what remains:

```bash
kubectl -n mcp-tunnel delete secret mcp-tunnel tunnel-connect
kubectl -n mcp-tunnel get pods,secrets
```

Nothing from this install should appear, except any renewal pods that stay on Argo CD.